**The Claude Tag API's six settings and what lies outside them**

The Claude Tag API can change six Claude Tag settings. It is a beta, offered to Claude Enterprise organizations only, and its reach over settings ends with those six. A Claude Tag setting that isn't among them gets changed in claude.ai. The same goes for the organization's Slack defaults, which live on the **Slack** page in Claude Tag settings.